**Tool permissions for Claude connectors**

A tool permission is the setting that each connector tool in Claude carries, such as **Always allow**, **Needs approval**, or **Blocked**. It is changed under the connector's tool permissions. Claude skips the approval question for a tool set to **Always allow**. A tool starts at **Needs approval**, unless its connector comes with that tool already allowed. On Team and Enterprise plans, Claude may still ask before using a tool that can make changes, even at **Always allow**, unless an admin allows it.